**Roles that the test can't find**

Deploying a setup file obtained outside the **Connect storage** dialog can produce roles with other names. The fix is to delete the storage destination, then connect a new one using a new bucket name and the dialog's file. An AWS account ID or region that differs from where you deployed also requires deleting and reconnecting the destination. Confirm too that the AWS setup finished with the dialog's file or values. Run these checks for Enterprise Frontier Safeguards (EFS, in beta) storage when roles have no fixed names, or the bucket passed earlier, and **Test setup** says "Anthropic could not assume the verify role".